Product Hunt is a plugin listed in the Claude marketplace at claude.com/marketplace/plugins/product-hunt. It gives users access to more than a decade of Product Hunt launch history from within Claude. With it, a person can compare tools using community reviews, discover startups worth researching, and create and manage launches of their own without leaving Claude.